"It has an ID and a domain, so are we live?" asks the product lead of a wind-farm inspection assistant. The developer has so far worked only in the browser, and nothing has been installed on the company's side.

They are not live yet. Creating an MCP tunnel in the Claude Console (MCP tunnels are a Claude Platform research preview for reaching MCP servers in a private network) moves no traffic. Traffic starts only when the tunnel stack is running inside the network and has dialed in with the tunnel token, and a CA certificate must be registered too.

The company runs Kubernetes, so Helm is the fit; Docker Compose would suit a single host. Either one supports both credential flows: programmatic access, where the stack fetches the token and registers a CA certificate itself, and the manual flow, where the developer supplies the secrets.